# Symptoms and causes: four early blockers in a Claude Enterprise MCP tunnel setup

**The Owner can't create the tunnel's tokens.** Check whether API key creation is turned on for the organization, because token creation depends on it. Confirm the other organizational conditions too: the Enterprise plan, an Owner, a location in a supported region, and access to MCP tunnels, which comes through a request to your Anthropic account team.

**An existing tunnel's page has no Connect tokens section.** That marks a research preview tunnel, as does a **Beta** badge or **Beta token**. Read "Upgrading from research preview" before the Docker Compose setup.

**cosign passed, but the digests came from the registry.** A pass proves less than it seems, because older signed releases also clear the signature check. Take the chart version and all three `sha256:` digests from the MCP tunnel releases page and verify again.

**Fewer than three artifacts verify.** Don't deploy the release, and look for the fix under "Verification fails". With cosign 3 or later, both checks must succeed for each artifact, shown here for the client image:

```bash
ID='^https://github\.com/anthropics/(mcp-gateway|tunnel)/\.github/workflows/publish\.yml@refs/heads/main$'
ISSUER=https://token.actions.githubusercontent.com
REF=us-docker.pkg.dev/anthropic-public-registry/images/tunnel-client@<client-digest>

cosign verify --certificate-identity-regexp "$ID" --certificate-oidc-issuer "$ISSUER" "$REF"
cosign verify-attestation --type slsaprovenance1 --certificate-identity-regexp "$ID" --certificate-oidc-issuer "$ISSUER" "$REF"
```

The other two references are `us-docker.pkg.dev/anthropic-public-registry/charts/tunnel@<chart-digest>` and `us-docker.pkg.dev/anthropic-public-registry/images/tunnel-gateway@<gateway-digest>`. If the signing identity has changed, the releases page gives the new value for `--certificate-identity-regexp`. When all three pass, deploy by those digests, and copy the release to a private registry if you want to use one.